**Q: I'm new to the Claude API. After adding someone to an RBAC group I see a `type` field in the response. Does it tell me the person's role, or whether the add worked?**

It tells you neither. The `type` field names the kind of object you received. The response from Add RBAC Group Member is an `RBACGroupMember` object, and for that object `type` is always `"rbac_group_member"`, whichever user or group is involved:

```json
{"type": "rbac_group_member"}
```

The details about this particular membership are in the other fields: `user_id`, `email`, `rbac_group_id` and `created_at`. This object comes from the RBAC Groups API, which only Claude Enterprise organizations can use.